**Q: I keep seeing "plugin source" and "marketplace source" around Claude Code plugins. I assumed they were two names for one setting. Are they?**

No, they are separate objects that answer different questions. A plugin source sits inside each plugin entry of `marketplace.json`, the file that defines a plugin marketplace, and it tells Claude Code where to fetch that one plugin. A marketplace source tells Claude Code where to fetch the marketplace file itself. So a marketplace that lists five plugins has five plugin sources in its entries, while the location of the `marketplace.json` file is described by a marketplace source. You write the marketplace source in settings, or Claude Code builds it when you run `claude plugin marketplace add`.